**I only look at my stock when something's already missing. Can restock help me get on a schedule, and will it nag me about it?**

It can offer a schedule, and it is told not to nag. Step 4 of the `restock` skill in Anthropic's Small Business plugin applies when Google Calendar is connected. After a restock that the owner found useful, Claude is instructed to offer to put a recurring block on the calendar for the reorder decision. The skill's reasoning is that reordering "works far better as a rhythm than as a fire drill." The offer is made once. If the owner says no or does not respond, Claude is told to drop it.